**Q: We already have an Anthropic MCP tunnel. I believe I can bring it under Terraform using just its ID instead of creating a new one. True?**

True. The `anthropic_beta_tunnel` resource in the Anthropic Terraform provider supports import, and an existing MCP tunnel is identified by its tunnel ID. The `terraform import` command takes the resource address and that ID:

```shell
terraform import anthropic_beta_tunnel.example_beta_tunnel '<tunnel_id>'
```

Replace `example_beta_tunnel` with the name of your own resource block and `<tunnel_id>` with the tunnel's identifier, which is prefixed with `tnl_`. For tunnels, the API requires a workload identity federation token with the scope `workspace:manage_tunnels` or `org:admin`, and it refuses API keys and `ant auth login` logins.